**`allowed_callers` lists users or API keys, I assume?**

The name sounds like access control for people on my team. Can I put key names in it?

It has nothing to do with people or keys. On a Claude API tool definition, `allowed_callers` describes the route by which the tool gets invoked. There are two kinds of caller, and you can name one or both:

- `"direct"`: Claude calls the tool itself.
- A code execution caller such as `"code_execution_20260120"`: the tool is called from inside a code execution container.

Here is a web search tool restricted to the first route:

```json
{
  "type": "web_search_20260209",
  "name": "web_search",
  "allowed_callers": ["direct"]
}
```

Putting both values in the array permits direct calls as well as calls from code running in the container.